An interactive fiction game switched to showing Claude's narration as it arrives. Since then, the line that logs each call's identifier crashes with `AttributeError`, although it worked on ordinary responses.

The cause is where the property is read. In the Anthropic Python SDK, `_request_id`, the ID to include when reporting a request to Anthropic, must be read on the top-level object that a method returns. On a nested object, or on a message built from a stream, reading it raises `AttributeError`. The game now reads it from a message assembled by a stream. Inside a `with client.messages.stream(...) as stream` block, the right property is `stream.request_id`, with no leading underscore:

```python
from anthropic import Anthropic

client = Anthropic()
with client.messages.stream(
    max_tokens=1024,
    messages=[{"role": "user", "content": "Describe the cave entrance."}],
    model="claude-opus-5-6",
) as stream:
    print(stream.request_id)
```

Non-streaming `client.messages.create()` calls in the game keep using `message._request_id`.